**Finding the release that brought middleware to the TypeScript AWS client**

Using middleware with the client became a supported feature of Anthropic's TypeScript package for AWS on 2026-06-05. A project that wants client middleware and is still on 0.3.0 is running a version older than the feature. The release that added it was version 0.4.0 of the AWS SDK package, located at `packages/aws-sdk` in the `anthropic-sdk-typescript` repository.